**Lovable MCP Server: visibility tools**

The Lovable MCP Server, listed in the Claude marketplace as the Lovable connector for building, iterating on, inspecting and deploying Lovable apps, provides two visibility tools:

- `set_project_visibility`
- `set_folder_visibility`

Both names start with `set_` and end with `_visibility`. They differ in the object they name, which is a project in the first and a folder in the second.